**Starting a fresh reporting script for Claude Enterprise. A colleague's old code calls `user_cost_report`. Should I copy it?**

It still runs, but you would be building on a legacy endpoint. On October 29, 2026, Anthropic marked four endpoints of the Claude Enterprise Analytics API as legacy: `usage_report`, `cost_report`, `user_usage_report`, and `user_cost_report`. The Usage and Cost API became a legacy API that day too. All of them remained supported, so your colleague's integration was not cut off.

The same date brought the Usage and Cost Analytics API, launched in beta with the `analytics-usage-cost-2026-08-24` beta header. It reports token usage and cost for Claude Enterprise and Claude Console organizations and can group results by user. Anthropic also provided migration guides for moving existing integrations off the legacy endpoints.